**Decision guide: prose or typed fields from an image with LlamaIndex's `AnthropicMultiModal`**

The Claude Cookbook's LlamaIndex multi-modal notebook (Python, published March 8, 2024) shows two ways to ask about an image through `AnthropicMultiModal`, LlamaIndex's class for image understanding with Anthropic models. The choice depends on what should come back.

**If a description in words is enough,** call `complete` on the LLM:

```python
response = anthropic_mm_llm.complete(
    prompt="Describe the images as an alternative text",
    image_documents=image_documents,
)
```

In the notebook, printing this response showed paragraphs of text about the picture.

**If code needs named, typed values,** use `MultiModalLLMCompletionProgram`. It bundles the image documents, a prompt template, the `AnthropicMultiModal` LLM and a Pydantic output class (a Python class with typed fields) into a single callable program. The notebook used it on `ark_email_sample.png` to extract stock-trade data, and the run produced fund ARKK with a Buy of TSLA, an integer `shares_traded` and a float `percent_of_total_etf`. What the call returned was already a Pydantic object, not a string of JSON, and printing it gave:

```
fund='ARKK' tickers=[TickerInfo(direction='Buy', ticker='TSLA', company='TESLA INC', shares_traded=93664, percent_of_total_etf=0.2453)]
```

**If you also want to see what the model wrote before parsing,** create the program with `verbose=True`. The notebook's program had this setting, and calling it printed the raw JSON behind a `> Raw output:` prefix:

```
> Raw output: {
  "fund": "ARKK",
  "tickers": [
    {
      "direction": "Buy",
      "ticker": "TSLA",
      "company": "TESLA INC",
      "shares_traded": 93664,
      "percent_of_total_etf": 0.2453
    }
  ]
}
```

That block was printed output, while the `response` variable held the parsed object with its nested `TickerInfo` entry.